An IT administrator at an architecture firm, Amara, hears from a colleague that an add-on they expected never showed up in their Claude Tag session. She wants to understand what determines which add-ons appear before she starts guessing.

In Claude Tag, these add-ons are Plugins, and Plugins are held by a Bundle. The Plugins that a Bundle holds load in the sessions that can use that Bundle. That gives Amara two questions: whether the Plugin is in the Bundle, and whether the colleague's session can use that Bundle.

The Claude API's beta Get Bundle Plugins endpoint settles the first question:

```
GET /v1/organizations/claude_tag/bundles/{bundle_id}/plugins
```

She supplies the Bundle's identifier, which starts with `capp_`, and looks for the Plugin's identifier in the `plugin_ids` array of the response.